After an OpenTelemetry destination exists, automation often needs to do more with it: see which destinations are configured, test one, update its settings, delete one that is no longer wanted, or attach or detach a single workspace. Each of these tasks has a method, so a script can handle them without the Claude Console. They belong to the same group as the create call that registers where Claude API spans go, the telemetry destinations API within the Admin API.